A newly hired engineer at a logistics firm tries to install Claude Code on her Linux workstation and gets `unable to verify the first certificate`. The firm's proxy inspects TLS traffic.

On macOS or Linux, two environment variables make the install trust the proxy's certificate authority (CA). `CURL_CA_BUNDLE` covers the `curl` downloads in the install script, and `NODE_EXTRA_CA_CERTS` covers the `claude install` command that the script runs afterwards. She asks IT for a PEM file with the proxy's root CA certificate, then sets both variables and installs in the same terminal:

```bash
export CURL_CA_BUNDLE=/path/to/corporate-ca.pem
export NODE_EXTRA_CA_CERTS=/path/to/corporate-ca.pem
curl -fsSL https://claude.ai/install.sh | bash
```

If a certificate error comes back, she needs a fuller file from IT, one that contains the public root certificates together with the proxy's full CA chain. Both variables should then point to that file.